**GitHub, Slack and Linear connectors for performance reviews**

Three Claude Cowork connectors supply evidence for engineering performance reviews. The GitHub connector pulls each report's merged PRs, the reviews they gave and the incidents they responded to over the period. The Slack connector surfaces threads where the person led, unblocked a teammate or drove a decision. The Linear connector, which is optional, lists the projects and epics they shipped and the cycle outcomes they owned.